**Q: New EFS bucket on Google Cloud: can I just rename the existing Terraform block and apply?**

No. For Enterprise Frontier Safeguards (EFS, in beta) on Claude Models on Google Cloud (Google managed), you add a second block, and Terraform isn't the first step:

1. Respond to the old bucket's open Safety Cases, which appear when automated review finds possible misuse, and wait until they close.
2. In `main.tf`, add a second module block and output under new names, then run the Terraform commands again.
3. Set up notifications for the new bucket.
4. Sign in as an admin and save the new bucket.

Afterward, keep the old bucket working until it expires. Anthropic still needs it for the data already stored.